**Build error log: `Fallbacks = [...]` will not compile in C#**

*What was attempted.* A developer using the Anthropic C# SDK on the Claude API noticed that refused requests ended with no answer. That is expected, since refusal fallbacks (handing a declined request to another model) are opt-in. The developer tried to list a fallback model directly on the beta messages request:

```csharp
Fallbacks = [new("claude-opus-4-8")],   // does not compile on the request
```

*Cause.* The request's `Fallbacks` property doesn't accept a bare collection expression.

*Fix.* Wrap the list in `new(...)` and send the beta flag on the `client.Beta.Messages` call:

```csharp
Fallbacks = new([new("claude-opus-4-8")]),
Betas = ["server-side-fallback-2026-07-01"],
```

This is the array form of server-side fallback, in which the caller names the models. It uses the same beta as the `"default"` form, `Fallbacks = new Default()`, and both are documented only for the Claude API and Claude Models on Google Cloud (Anthropic managed).

*Second check after the build passes.* Compiling doesn't make a model name permitted. Two Sonnet models restrict what the array may contain:

| Requested model | Models the array may name |
|---|---|
| `claude-sonnet-5-5` | `claude-sonnet-5` only |
| `claude-sonnet-5-6` | `claude-sonnet-5-5` and `claude-sonnet-5` only |

The developer's service called `claude-sonnet-5-5`, so `claude-opus-4-8` was not an allowed entry. The final version read:

```csharp
Model = "claude-sonnet-5-5",
Fallbacks = new([new("claude-sonnet-5")]),
Betas = ["server-side-fallback-2026-07-01"],
```